Helping clients turn the potential of AI into "meaningful business results" is how a Bain & Company executive described the goal of the firm's partnership with Anthropic, announced on August 25, 2026. In this account, Anthropic contributes frontier AI technology and Bain contributes deep strategic and industry expertise. The speaker was Bain's Executive Vice President and Global Head of Partnerships, Philippe d'Arabian.